Whether a user has accepted the GPL depends on what they do with the software. Receiving a copy or running it requires no acceptance, and the same holds for ancillary propagation occurring solely as a consequence of receiving a copy by peer-to-peer transmission. Modifying or propagating a work covered by the License signals acceptance, because the License is the only grant of permission for those acts, which otherwise infringe copyright. This line is drawn in section 9 of the GNU General Public License v3.0, "Acceptance Not Required for Having Copies," reproduced in THIRD_PARTY_NOTICES.md of anthropics/skills for FFmpeg 7.0.2.